A logistics company runs its shipment-tracking assistant on Claude Platform on AWS and wants a workspace's data encrypted with a key the company controls. The platform team has several AWS accounts and a habit of creating keys in whichever account and region the engineer happens to have open.

The feature that fits is customer-managed encryption keys (CMEK), which uses an AWS KMS key that you create and attach to a workspace. Placement has two rules. Create the key in the AWS account that hosts your organization, and create it in the same region as the workspace it will be attached to.

In the AWS KMS console, switch to that region before clicking **Create key**. With the AWS CLI, pass the region to `aws kms create-key` through `--region <REGION>`.